`/first-run` gives a guided walkthrough of the computer-use-best-practices quickstart (anthropics/claude-quickstarts) when its folder is opened in Claude Code. Without Claude Code, three commands start the quickstart:

```bash
python -m pip install -r requirements.txt && python -m playwright install chromium
echo "ANTHROPIC_API_KEY=<YOUR API KEY HERE>" > .env
python -m computer_use "open TextEdit and type hello world"
```

This task moves the user's real mouse and keyboard, so the README says to read its caution block first, which strongly discourages running the agent outside a virtual machine.